**Code review: provisioning a telemetry destination on Claude Platform on AWS**

The change under review registers an OpenTelemetry destination through the beta telemetry destinations endpoint, with an authentication header for the collector:

```bash
curl https://aws-external-anthropic.$AWS_REGION.api.aws/v1/organizations/telemetry_destinations \
    -H 'Content-Type: application/json' \
    -H 'anthropic-version: 2026-10-21' \
    --aws-sigv4 "aws:amz:$AWS_REGION:aws-external-anthropic" \
    --user "$AWS_ACCESS_KEY_ID:$AWS_SECRET_ACCESS_KEY" \
    -H "x-amz-security-token: $AWS_SESSION_TOKEN" \
    -H "anthropic-workspace-id: $ANTHROPIC_AWS_WORKSPACE_ID" \
    -d '{
          "endpoint_url": "https://gateway.example.com",
          "headers": {"authorization": "collector-token"},
          "workspaces": {"type": "all"}
        }'
```

**Request setup: approved.** The host is the regional `aws-external-anthropic` address, and `--aws-sigv4` uses the same region with the service name `aws-external-anthropic`. The access key pair goes in `--user`, the session token in `x-amz-security-token`, and the workspace ID in `anthropic-workspace-id`. The `anthropic-version` header is `2026-10-21`.

**Coverage: please change.** The description says that this collector is meant for three workspaces only, but the body covers all of them. The matching type is `"include"`, under which the destination covers the workspaces on its list and no others. The author suggested `"exclude"` with the unwanted workspaces listed. That type covers every workspace of the organization except the listed ones, so a workspace created next month would send spans here until someone adds it to the list.

**Follow-up job: note the side effect.** The description also mentions a nightly update that sets the `authorization` header again. An update that sets a header value always changes the destination's `updated_at` timestamp, including when the value is identical to the old one. An alert on that field would fire every night. Header values can't be compared first either, because the API never returns them and shows only `header_names`.